**Counting failures without opening the results file**

*To report how many requests in a Claude Message Batch failed, I'm about to read all the results and add them up myself. Is there a shortcut?*

The Message Batches API already keeps those numbers. Retrieve the batch with `messages/batches/retrieve` and read its `request_counts` object. It holds a count of the requests still processing, plus one count for each result type: `succeeded`, `errored`, `canceled` and `expired`. For a just-created batch of two requests, that part of the response looks like this:

```json
{
  "request_counts": {
    "processing": 2,
    "succeeded": 0,
    "errored": 0,
    "canceled": 0,
    "expired": 0
  }
}
```

In the Python SDK, the object is `message_batch.request_counts` on the batch that `client.messages.batches.retrieve` returns.